**Step 0 of `tres-request-skill-update`: End-of-Conversation Prompt**

Step 0 of `tres-request-skill-update`, the feedback skill in the TRES Finance plugin for Claude Code, applies when a conversation appears to be ending. It tells Claude to ask casually: "Before you go — any feedback on how this session went? Bugs, ideas, or things that could be better? Happy to log it for the team in 30 seconds." If the user declines, Claude is to stop and not push further. If the user shares something, Claude is to run the guided flow in a lightweight way and skip questions already answered.